Privacy assessments in Vanta have two listed tools, `createPrivacyAssessment` and `createPrivacyAssessmentVersion`. Five more tools deal with data and its processing: `createDataController`, `createControllerProcessingActivity`, `createProcessorCategoryOfProcessing`, `createDataInventoryCustomFields` and `createDataSubjectRequest`. The plugin that lists these seven is the Vanta connector in the Claude marketplace on claude.com. Which of them a person can use turns on that person's permissions and on what the connected organization has enabled.